A given External Storage may be unsuitable for the setting that a new Workspace tries to attach it to. When the Claude API's beta Create Workspace call rejects a request for this reason, two values explain the problem: `field` identifies which setting refused the storage, and `message` states the cause. These settings sit under `inference_data_privacy`, which needs the `efs-2026-10-01` beta header value. The status is 400 and the error code is `storage_not_attachable`.